Four calls start a share in the Zoom Video SDK for Windows: `startShareScreen(monitorId)`, `startShareView(hwnd)`, `startShareComputerAudio()` and `startSharingExternalSource(source)`. Sharing ends with `stopShare()`. State checks come from `isOtherSharing()`, `isSharingOut()` and `isShareLocked()`, while `lockShare(lock)` and `enableMultiShare(enable)` change how sharing is allowed. An `IZoomVideoSDKWhiteboardHelper*` is available through `getWhiteboardHelper()`. According to the Zoom plugin's guide in Anthropic's knowledge-work-plugins repository, all of these live on the object that `getShareHelper()` returns, `IZoomVideoSDKShareHelper`.